Someone who wants the HTML for an email, along with a live preview of it, can get both by describing the email they have in mind. The Claude marketplace listing that offers this is for the Constant Contact app, which produces the HTML from the user's description and then renders the preview.